**Glossary of levels: where a Claude Tag value can originate**

Each channel or workspace object in the Claude Tag API (beta; Claude Enterprise organizations only) carries `sources`, written `Sources` in C# and Go. For any setting except instructions, a read of what applies names the level that sets the value. A read of stored values names the channel or workspace itself, or gives `null` for an unset setting. A source's ID field, where its type has one, is never `null`.

**`default`:** The built-in default, reported as `{"type": "default"}` when no level sets the value. No ID field.

**`slack_channel`:** The channel being read, identified by `slack_channel_id`.

**`slack_default`:** The organization's Slack defaults. No ID field.

**`slack_grid_channel`:** The same channel as set up under another workspace of its Enterprise Grid. Its `slack` field holds Slack's own `workspace_id` and `channel_id`.

**`slack_parent_channel`:** The parent of a code channel, identified by `slack_channel_id`. A code channel is one that was started from another channel, the parent. The parent sits between the code channel and the workspace only while it is a public channel in that same workspace, and it passes down just two things: the instructions and the environment. Code channels also differ under the `mention_only` reply mode, where Claude replies to a person's messages with no mention.

**`slack_workspace`:** The workspace, or settings stored on its Grid, identified by `slack_workspace_id`:

```json
{"type": "slack_workspace", "slack_workspace_id": "slws_011CZkZnWa7xPc3uJfZe5LgT"}
```

Since `slack_channel` and `slack_parent_channel` share an ID field name, check `type` to learn whether the ID points at the channel or at its parent.